# Postmortem: a lost afternoon with IAM roles and Claude Managed Agents on Amazon Bedrock

**Summary.** A developer testing Claude Managed Agents on Amazon Bedrock (beta) from a laptop hit three separate credential and role problems.

**Problem 1: the client couldn't get the role's credentials.** The environment was already correct: an IAM role for signing, `AWS_REGION` set to a region where Claude Managed Agents is available, and `AWS_BEARER_TOKEN_BEDROCK` unset so that AWS credentials would sign the requests. Upgrading to the latest SDK is the first remedy, and here it didn't help. The second remedy did. With AWS CLI version 2, he loaded his profile's credentials into the shell, substituting his profile's name for `my-profile`:

```bash
eval "$(aws configure export-credentials --profile my-profile --format env)"
```

**Problem 2: stale credentials.** Later the exported credentials expired. He changed `AWS_PROFILE`, overlooking that exported credentials take priority over `AWS_PROFILE` in that shell. The fix was to rerun the command and restart the program.

**Problem 3: one permission set for two jobs.** He had copied the signing role's permissions to the role named in `execution_identity`. That required field names the IAM role that an agent's sessions run as, unless a session names a different role. A session's role needs different permissions from the role that signs requests, and Claude Managed Agents defines its own `bedrock:` IAM actions.

**Follow-up actions.**
- Build each role's policy from the permission lists in AWS's guide to Claude Managed Agents, which covers both roles.
- Note for multiagent work that subagents in a coordinator's session take the session's role rather than the role of their own agent.